A research nurse has been handed a stack of discharge summaries and asked to fill a spreadsheet with each patient's smoking status and ejection fraction. Her supervisor wants to know where each number came from, and he does not want blank cells filled with a best guess.

The clinical-note-extract skill, named `clinical-note-extract-skill` in its SKILL.md, is built for this job. It lives in the healthcare plugin of Anthropic's anthropics/healthcare GitHub repository and extracts structured data from clinical notes against a schema that the user defines. Every value comes back with a span citation, meaning the verbatim words from the note that support it. Every absence comes back as an explicit null with a reason instead of a guess. The nurse can trace each filled cell to its sentence and can see which variables a note never stated.